**Q: What is Amazon Q in Connect, and who is it for?**

Amazon Q in Connect is the AI-driven customer service assistant of Amazon Connect, and Amazon Connect uses Claude to power it. The assistant is built for two groups. The first is customer service agents, who need real-time support while they work to resolve complex issues. The second is end-customers, the people contacting a business, who want immediate self-service across voice and digital channels. Anthropic's case study on the product describes this as a dual focus: the same assistant helps human agents with hard cases and also serves end-customers directly.